**Q: Two gaps in my Claude Managed Agents event handler: I can't see usage anywhere, and I don't know what fires when the agent calls one of my own tools. Event names, please?**

Usage lands on `span.model_request_end`. Add a branch for that event type and read the usage from it.

Calls to your own tools arrive as `agent.custom_tool_use`. Your runtime code must handle that event each time the agent invokes a custom tool, so treat it as a recurring branch of the loop and not a one-off.

| Need | Event |
|---|---|
| Usage | `span.model_request_end` |
| Custom tool call | `agent.custom_tool_use` |

Both come through the session's event stream, which should be open before you send the kickoff event that starts the run.